A solo practitioner faces a court deadline to serve his client's infringement positions. He has a complete-looking chart generated that afternoon and is tempted to sign it and send it as it stands.

The patent-mode guardrails of the `/claim-chart` skill, in the litigation-legal plugin of Anthropic's claude-for-legal repository, say the chart is not ready for that use. Under the heading "Rule 11 / Patent Local Rule," the skill notes that infringement and invalidity contentions require a reasonable inquiry and a non-frivolous basis. Its conclusion is exact: "A chart out of this skill is a draft, not a contention." The same holds whether he ran the skill with `--infringement` or `--invalidity`. The skill's closing summary also carries a reminder that every cell is a lead, and the plugin leaves reviewing, verifying and deciding to the lawyer before anything is served.